# Support desk: "The thinking text from Claude looks uneven"

**A developer writes:** We stream from the Claude API with the thinking `display` value `"summarized"`. On Claude Sonnet 4.6 the text starts detailed and then thins out. It arrives in bursts, and some events are blank. Are we losing data?

**Reply:** Each of those symptoms matches normal behavior.

*Thinning detail.* You are reading a summary rather than raw thinking. Another model writes it, retaining the key ideas, and the thinking model never sees it. On Claude Sonnet 4.6, Claude Opus 4.6, Claude Opus 4.5 and Claude Haiku 4.5, the opening lines of that summary carry more detail than the remainder. Because output tokens reflect the full thinking, the count won't correspond to the summary on your screen.

*Bursts.* The stream handles content in batches, so a large piece of thinking text can land between small ones.

*Blank events.* A `thinking_delta` event, which delivers thinking text during a stream, can be empty even in a block that has text. Don't conclude from one blank event that the block is blank.

*If you change models.* Timing depends on the model. Some stream the summary while Claude thinks. On Claude Opus 5.6 and Claude Sonnet 5.6, a block's summary comes only once that block's reasoning has ended.

*If you change `display`.* The events carry different content:

- With `"omitted"`, you get an empty string, in at least one event.
- With `"updates"`, progress update blocks have text and reasoning blocks have an empty string.
- With `"titles"`, every event that has text holds one thinking title.
- With `"summarized"`, your current choice, they hold the summary text.